**Q: Claude Code claims my background session "has no saved transcript" and stopped before its first response, but I watched it finish a response. Is the message wrong?**

It can be on older versions. Before Claude Code v2.1.214, an unreadable folder in `~/.claude/projects` could make the transcript scan miss a saved conversation. The result was the "This session has no saved transcript" refusal even for a session that had completed a response. Update to v2.1.214 or later, which tolerates unreadable folders during the scan. This explanation applies when both conditions hold: the session did finish a response, and you are running a version earlier than v2.1.214.